**We like the idea of slow tools not blocking Claude, but nobody on our small team wants to maintain the loop. Options?**

Look at async tools in Claude Managed Agents, which is the option where Anthropic runs the tool loop for you.

Async tools also exist on the Claude Messages API, but there the loop is your application's job. Your code answers the slow call right away with a `tool_result` block whose `status` is `"running"`, runs the work, keeps track of the running calls, does the waiting, and sends each result when it's ready. The Messages API route fits a team that already has a tool loop or wants to build one, while Claude Managed Agents fits a team that would rather have Anthropic run it.